Two sisters are opening a dog-grooming shop and have run into a question about their partnership terms that they cannot settle by reading. They want a lawyer whose advice fits the place where they do business, and they would like it soon.

The LegalZoom connector for Claude has a path for this point. Its Claude marketplace listing says that when matters require professional expertise, users are routed directly into LegalZoom's network of vetted attorneys for "timely, jurisdiction-specific guidance," meaning advice tied to the relevant legal jurisdiction. The routing is conditional: it applies when the matter calls for a professional. According to the listing, the matters range from contract questions to small business issues, so the sisters' partnership question falls within that range.